A sports-analytics company already has a scouting agent that once led its own helpers. Now the team wants to reuse it as a worker under a new season-preview agent. They switched off the scout's batch runs first, expecting that to make it an ordinary helper, yet creating the new lead agent fails.

The cause is the scout's `multiagent` field. In Claude Managed Agents (beta), a create or update request fails validation when the coordinator's roster, its list of agents to delegate to, includes an agent that itself has `multiagent` set. The rule covers either `multiagent` type, and `workflows: {"type": "disabled"}` on the scout makes no difference. Only the session's coordinator delegates, so depth beyond 1 is rejected.

To fix it, the team rosters a scouting agent with no `multiagent` field at all, and places any helpers the scout needed directly in the season-preview agent's roster.